Priya handles the books at a small video production agency. A producer has just asked whether a client's campaign is still profitable, a freelancer's receipt needs recording, and a bill has to go out today. The agency keeps its finances in Productive, and the Productive connector for Claude has a budgeting and finances area. It can read and create invoices, expenses, payments and purchase orders, and it can check budget and margin status. Priya can ask Claude where the campaign's budget and margin stand, have it create the expense for the freelancer's receipt, and have it create the client's invoice. Claude works with her live Productive data under the same permissions she has in the app, according to the connector's listing.